**Validation error after a search tool returns mixed blocks**

A Claude API request fails validation when a custom search tool sends back citable results and some other block type, such as a plain text note, in the same tool output. The cause is a uniformity rule on the `content` array of a `tool_result`: it holds either only `search_result` blocks or none of them. User messages are looser, since search results at their top level may be combined with text, images or documents. To fix the error, remove the other blocks from the tool result, or move supporting text inside a search result's own `content` array.